A platform engineer at a logistics company runs a small proxy to Amazon Bedrock on every laptop and wants Claude Desktop's model requests to pass through it. Her organization manages Claude Desktop 3P, where the app sends requests to the company's own inference provider, through Anthropic's hosted Enterprise Admin Console.

She can point the app at the proxy from the console's **Connection** page. The **Gateway base URL**, **Bedrock base URL**, and **Vertex AI base URL** fields normally take an `https://` URL. They also accept `localhost`, `127.0.0.1`, or `[::1]`, over `https://` or `http://`, provided every device runs Claude Desktop 1.52386.0 or later.

She should first confirm that the proxy or tunnel really runs on every device. Claude Desktop sends model requests to whatever program answers at that address, so a local address is appropriate only in that setup.